Before approving a new tool for his engineers, a team lead wants a full inventory of what arrives with the Apify plugin for Claude. His question is simple: how many parts are there, and what is each one called?

The Apify plugin includes five skills and one agent. The skills are:

- `apify-actor-development`, for developing, debugging and deploying Actors
- `apify-actorization`, for converting existing projects into Actors
- `apify-generate-output-schema`, for generating an Actor's output schemas
- `apify-sdk-integration`, for adding Apify to an existing application
- `apify-ultimate-scraper`, for scraping data from platforms such as Instagram and Reddit

The single agent is named `apify`, and it routes user requests to the appropriate skill or MCP tool based on intent. Actors, which several of the skills work with, are Apify's serverless cloud programs for web scraping, automation and data processing. The lead therefore has six components to review.